A Claude subscriber on Max, Ultra or Team who has their plan refunded may still hold API credits afterward and wonder what becomes of them. That balance can be spent up to its expiry, but it can't be refunded, and further credits stop coming. These rules apply to the monthly API credits that were claimed on the Max, Ultra or Team plan before the refund.